**Design Note: The Chart as a Working Surface in Claude.ai**

When someone asks Claude in a Claude.ai chat to lay out the tradeoffs among grant funders, the visual is delivered within Claude's reply, and it is something the person keeps working with. Three behaviors support that use.

**Linked narrowing.** Claude can draw the funders as a risk-reward scatter, with one point per grant. Applying a filter reduces the chart and the table in step. Buttons take the picture and produce a ranked shortlist from it.

**Detail without losing the overview.** A click on any point has Claude expand that grant's full profile below the chart, and the chart itself stays put. The same thing can be requested in a message, such as asking Claude to open the NSF CAREER dot and give its deadline, its page limits and what makes an application competitive.

**Return visits.** A funding list changes as applications go out. Save as Artifact lets the researcher come back to the chart in mid-season. After submitting a grant, the researcher tells Claude, and Claude redraws the chart with the new landscape.

Grants are only one application of asking for a tradeoff chart. A manager deciding on staffing, or a team setting roadmap priority, also holds several variables at once. The same kind of request suits those decisions and any other that a single-column sort cannot settle.